A key management service (KMS) is the cloud service that holds your key when you use Anthropic's customer-managed encryption keys (CMEK). Anthropic encrypts stored data with data keys, and it calls your KMS to wrap (encrypt) or unwrap (decrypt) a data key in order to write or read that data. Each of those calls is a round trip from Anthropic to your KMS and back, so reads and writes of stored data can take slightly longer.